**`quickdesign image generate` with nano-banana-2 and three references**

`quickdesign image generate --model nano-banana-2` is the command that the QuickDesign skill uses for a multi-reference image edit. In its pattern, the avatar photo is `@Image1` and supplies identity, the product side photo is `@Image2` and serves as the product hero, and the product top photo is `@Image3` and supplies detail. The labels follow the order of the `--reference-image` flags.

```bash
quickdesign image generate \
  --model nano-banana-2 \
  --reference-image /path/to/avatar.jpg \
  --reference-image /path/to/product-side.jpg \
  --reference-image /path/to/product-top.jpg \
  --aspect-ratio 9:16 \
  --resolution 2K \
  --prompt "@Image1 holds a sneaker matching @Image2 exactly (replicate the stitching pattern visible in @Image3)..." \
  -o ./edit.png --wait
```